**RBAC Roles API: availability**

The RBAC Roles API is the part of the Claude API that deals with RBAC (role-based access control) Roles, and it is available to Claude Enterprise organizations only. The limit covers the API as a whole, so it applies to Get RBAC Role, the endpoint at `GET /v1/organizations/rbac_roles/{rbac_role_id}` that retrieves a role by its ID.